**Q: Do I have to pay for another run? My rewritten prompt's results sit in `experiment-a/` next to `baseline/`, and the claude-api skill's full eval viewer only counts "1 variant".**

A rerun isn't needed, because the problem is the directory name. The report builder picks up variant directories named `baseline` or `v<N>`, such as `v1`. A directory called anything else, like `experiment-a`, is skipped silently, so the header count is your clue.

Rename the directory to `v1` and rebuild the report:

```bash
node "$B" .claude/hillclimb/<flow>/
```

Here `$B` is the path to the builder, `build-report.mjs`. Then reopen `report.html` and confirm that the header shows the variant count you expect.